A junior equity research associate has to walk into a 7am meeting with something useful to say about the stocks her team covers, and her drafts keep turning into long news digests. The morning-note skill was written for this job. It belongs to the earnings-reviewer agent plugin in Anthropic's GitHub repository anthropics/financial-services, where its instructions sit at `plugins/agent-plugins/earnings-reviewer/skills/morning-note/SKILL.md`. The skill has Claude draft a concise morning meeting note that summarizes overnight developments, trade ideas and key events for coverage stocks. Its description says it is designed for the 7am morning meeting format and names the intended style as "tight, opinionated, actionable". The repository's README adds that its agents draft analyst work product for review by a qualified professional and that nothing in it is investment advice, so the note remains a draft for human sign-off.